The `action` field in a rule for Anthropic's hookify plugin decides what happens when the rule matches, and it takes one of two values. `warn` is the default: it shows a warning but allows the operation. `block` prevents the operation from executing (PreToolUse) or stops the session (Stop events). The hookify README advises setting `action: block` for dangerous operations and setting `action: warn`, or omitting the field, for informational warnings.